**Passing and failing product copy in the `seo-ai-visibility` catalog refresh: a comparison**

The catalog refresh in the `seo-ai-visibility` skill of Anthropic's Small Business plugin grades each product field as pass or fail. The conditions for passing differ by field.

| Field | What a pass requires |
|---|---|
| Title | It names the product in plain terms, runs under about 70 characters, and is neither a bare SKU (a product code alone) nor a keyword pile. |
| Description | It has at least a few real sentences covering what the product is, what it fits, what is included and what makes it different. |
| Image alt text | It exists on every image and describes the image instead of repeating the product title. |
| SEO title and description | They are present, unique, under the length limits and distinct from the product title. |

The skill's examples show two ways for a title to fail and one way to succeed:

```
Bad:   HVAC-FLT-2025-B
Bad:   Best Premium High Quality Air Filter Furnace AC HVAC MERV 13 Cheap
Good:  MERV 13 Pleated Furnace Filter — 20x25x1, 6-Pack
```

The good title says what the item is and follows with the distinguishing detail. Brand, model, size and material belong there when they matter to a buyer. Before writing such copy, Claude is told to read the shared voice profile, since product copy carries a store's voice as much as email does.

Alt text, the written description attached to an image, gets a similar contrast:

```
Bad:   MERV 13 filter buy online best price
Good:  White pleated furnace filter, front view, showing the 20x25x1 size
       printed on the cardboard frame
```

The skill ranks accessibility first and search benefit second for this field. The good version serves a person who cannot see the picture, while the bad one holds sales keywords.